**Q: Section order on a `k12-lesson-differentiation` math worksheet?**

The math reference of Anthropic's `k12-lesson-differentiation` skill, in the anthropics/k12-teacher-skills repository, gives one outline for all three tiered student worksheets. From top to bottom:

1. A title naming the group and the lesson: `# [Group A / Group B / Group C] — [Lesson Title]`
2. Name and date lines
3. A Vocabulary section, followed by the sentence supports
4. The problems, one at a time
5. Any tier-only add-ons, such as the Above tier's "Go further" extension, each under its own heading
6. An "If you finish early" section
7. A "Reflect" section

The outline defines each worksheet document's `sections`. Groups A, B and C correspond to the below, at and above grade-level tiers.